Threshold compaction (beta) on the Claude API can fail on requests that include `tools`. The feature runs an internal summarization step when the conversation reaches its token trigger, and during that step the model named in the request occasionally calls one of the defined tools when it should be writing the summary. The response then carries a `compaction` block, the content block that normally holds the summary, with `content: null`. With the Python SDK, where `response` is the result of `client.beta.messages.create`, the failure can be detected like this:

```python
compaction_block = next(
    (block for block in response.content if block.type == "compaction"), None
)
failed = compaction_block is not None and compaction_block.content is None
```